An editor with hours of recorded interviews needs a cut that can then be finished in an editing program. One plugin in the Claude marketplace is presented for that job. According to its listing, it produces a cut from the interview footage, and the editor can complete the work in any of three programs: Premiere Pro, DaVinci Resolve or Final Cut Pro, abbreviated FCP. The plugin is called Eddie AI.